An auditor listing the gaps in a company's permission controls asks when employees' plugins can still approve generic prompts despite managed policy. Claude Code's sec-default mod states limits on its hold over the plain prompt, an ask that names nothing and that no host answers. That hold depends partly on managed settings setting permission policy, and three kinds of managed source read as setting nothing: one that was denied, one that has not arrived yet, and one that is replaced by an administrator's higher one. What the engine takes from every source is the exception and still counts. The mod also does not see `--restricted`. The consequence belongs in the audit: where nothing is set, every ask that names nothing, the engine's safety prompts included, is a person's plugin's to settle.